A hobbyist's garden-planning agent trims old weather-tool results with a hand-written loop. Before replacing the loop with a built-in option, she writes a short README note on the feature and, for completeness, adds a line on how its data is handled.

The built-in option is context editing on Claude Platform, a beta feature (header `context-management-2025-06-27`) that clears specific content from conversation history; `clear_tool_uses_20250919` handles old tool results. Its data handling has two separate statuses:

| Program | Status |
| --- | --- |
| Zero data retention (ZDR) | Eligible, with restrictions applying to Covered Models |
| HIPAA | Not eligible |

An accurate note keeps both parts. ZDR eligibility comes with the Covered Models caveat, and being ZDR eligible does not make the feature HIPAA eligible. These terms apply to `/v1/messages` requests that use `context_management`.